Claude Haiku 4.5 is listed for compaction (beta condensing of conversation history) under Managed Agents alone. It appears there on the Claude API, on Claude Platform on AWS, and on Claude Models on Google Cloud (Anthropic managed). No platform lists it for threshold compaction through the Messages API, the opt-in form enabled by a `compact_20260112` edit. Claude Haiku 5.5 is the only Haiku model on the Messages API lists.